**If I revert a variant while working through the single-agent-loop-kit plan, I assume its number is freed up and the next change reuses it?**

No. In the worklist of the `skill/templates/PLAN.md` template in Anthropic's single-agent-loop-kit repository, a reverted variant keeps its number and is skipped. Each variant, meaning the version of the system produced by one change, is compared with the last variant that was kept. So a change that follows a reverted one is measured against the most recent kept variant, and the reverted one is passed over. Numbers are assigned in the order the changes are actually made, and for that reason the template tells you to leave the variant field blank until a change starts.